**Test plan: a client that answers waiting calls**

This plan covers a client for Claude Managed Agents sessions with async tools (beta, header `managed-agents-2026-04-01`). In these sessions, the agent's scripts make tool calls, and some calls wait on the developer for an answer. The failure under test is an `exhausted` error (a `session.error` event whose `retry_status` type is `exhausted`) from outside a model request that arrives while the server starts to run a thread again. Because this can happen right after an answer or a message, feed the client simulated events in that order.

| Case | State before the error | Idle reason to simulate | State of the scripts |
| --- | --- | --- | --- |
| A | Thread at `requires_action`, and a call still waits on you | `requires_action` | Open |
| B | You answered the last waiting call | `retries_exhausted` | Open until the thread next runs |
| C | The server resumed its work on a `running` thread | `retries_exhausted` | Open until the thread next runs |

**Checks for case A.** The client must not mark its last answer or message as read, because that input stays unread until the thread gets its next input. It must also keep tracking the scripts as open.

**Checks for cases B and C.** The client must expect the server to end every open script when the thread next runs. No exception exists for scripts that wait on the developer, so the client can't count on finishing one later.

**Coverage.** Run all three cases for subagent threads as well as for the primary thread, since this error can hit any thread that the server is starting to run again.